**Q: How long does Claude Code wait on a website that stops sending anything when it fetches a page? It used to feel like forever. Can I change that?**

Since Claude Code 2.1.336, the WebFetch tool gives up after 30 seconds with no data from a site. Before that release it waited a minute or more. The limit measures silence, meaning time with no data arriving from the site.

To change the limit, set the environment variable `CLAUDE_CODE_WEBFETCH_SILENCE_MS`. A value of 0 turns the limit off:

```
CLAUDE_CODE_WEBFETCH_SILENCE_MS=0
```